After a week of testing a recruiting platform, a developer finds six records for the same staffing agency in his Claude organization. His code calls `client.user_profiles.create` in the Anthropic Python SDK every time someone opens the billing settings, always with the same `reference_id`. He assumed that a repeated ID would return the earlier record.

On Claude Platform, every create request for a user profile produces a new profile, even when `reference_id` matches an earlier one. A user profile is the record that stands for one customer, and `reference_id` is the developer's own ID for that customer.

For Linked billing, the Claude API beta that bills requests to a customer's Claude organization, the fix is to create the profile a single time. He stores the returned ID with the agency's record and reuses it whenever the agency links.